Flagged concerns in spec.md, the requirements and design spec that Claude writes in Claude Academy's AI-native SDLC playbook, are what the product owner works through first. The playbook's reasoning is that these are the points an analyst would have escalated in a traditional process. Each concern gets resolved between the product owner and the relevant policy owner, and this happens before the engineering team sees the spec.